A DevOps engineer has a pipeline that produces review text, but the text stays in the job logs where authors never see it. She wants the verdict and the write-up to land on the pull request itself.

The `review-pr-ci` command in Anthropic's claude-cookbooks repository does this in its fourth and final step, posting the review to GitHub with one command:

```
gh pr review $ARGUMENTS --body "YOUR_REVIEW_BODY" --approve|--request-changes|--comment
```

`$ARGUMENTS` is the pull request number, and `YOUR_REVIEW_BODY` stands for the formatted review text. One of the three flags follows: `--approve` when no significant issues were found, `--request-changes` for critical issues that must be fixed before merging, or `--comment` for suggestions or minor issues that don't block merging. The file adds a warning: `gh pr review` produces no output on success, so it should be run only once.